**Q: What's the stated point of the Slack connector for Claude? Is it meant only for reading Slack?**

It is not limited to reading. The Slack connector's listing in the Claude marketplace says that connecting to Slack lets users "share messages and create canvases directly to simplify collaboration and boost productivity." Those benefits are the listing's own claims about the connector. Sharing messages and creating canvases both put new content into Slack, and the connector's tool list reflects this with `slack_send_message` for messages and `slack_create_canvas` for canvases. The same listing separately describes searching and retrieving Slack data.